Should a service recreate its agent whenever it starts a run? With Claude Managed Agents (beta), the answer is no. Agents are persistent, and the intended pattern is to create each one a single time and then reference it by ID. When creation happens in code, it belongs in setup, and the resulting identifier gets stored for later use. In Anthropic's Rust SDK that identifier is the `id` returned by `client.beta().agents().create(params).await?`.